SEP-994 (created 2025-07-17) gives four reasons why a growing Model Context Protocol (MCP) community needs clear communication guidelines. Consistency means every contributor knows where and how to communicate. Transparency means project decisions are visible and accessible. Efficiency means each discussion is directed to the most appropriate channel. Security means proper processes exist for handling sensitive issues.